**Q: If the same network ends up twice in my Claude API IP allowlist update, the API quietly merges the copies, doesn't it?**

It doesn't. When two elements of `ip_ranges` are the same network, the Claude API's beta IP Allowlist returns the error `ip_allowlist_duplicate_range` with HTTP status 400.

The error's `details` object, of type `BetaIPAllowlistDuplicateRangeErrorDetails`, identifies the network that was repeated:

```
error_code: "ip_allowlist_duplicate_range"
ip_range: string
```

The `ip_range` string gives the network in normalized form. Use it to find the two matching elements in `ip_ranges`, remove one of them, and send the request again.